Configuration kept in `.env.local` matches the old claude-cookbooks setup of Anthropic's Slack example for Claude Managed Agents, and the current code looks in a different file. The claude-cookbooks README words the change this way: "Configuration is read from `.env`, not `.env.local`." A person coming from the earlier version therefore needs the settings in `.env` to run the claude-quickstarts version of the Slack × Claude Managed Agents app.